Start in a new, empty directory when your Claude Enterprise MCP tunnel needs a certificate authority (CA) of your making whose key goes into the deployment. One command leaves a key and a certificate there:

```bash
(umask 077; openssl req -x509 -newkey ec -pkeyopt ec_paramgen_curve:secp384r1 \
  -pkeyopt ec_param_enc:named_curve -nodes -sha384 -days 1825 -keyout ca.key -out ca.crt \
  -config <(printf '%s\n' '[req]' prompt=no distinguished_name=dn x509_extensions=ca \
    '[dn]' 'CN=MCP Tunnel CA' '[ca]' basicConstraints=critical,CA:TRUE,pathlen:0 \
    keyUsage=critical,keyCertSign,cRLSign subjectKeyIdentifier=hash))
```

The output, `ca.key` and `ca.crt`, must serve no purpose beyond this one tunnel. Creating it is step one of the option called "Your own CA".